A nonprofit's volunteer programmer has a working, tested core for a membership site, and now the board keeps asking for additions, starting with sign-up for new members. Anthropic's agentic coding guide says to expand scope gradually: once core functionality is working and tested, add new requirements incrementally. For each feature, ask Claude Code to write the tests first and then implement it. According to the guide, this prevents scope creep, the uncontrolled growth of a project, and maintains code quality. It also suggests using Claude Code's command-line workflow for focused commands in place of one massive "build everything" request. For sign-up, the guide's pair of commands is "write tests for user registration" followed by "implement the registration logic to pass these tests".